The newest [GOAL] line in force is the only one that counts as the goal in the claims ledger of the math-proof plugin's siege skill. For that reason the judge sub-agent is told never to add another [GOAL] line for the same claim merely to re-word it. A further line is written when the status changes, from OPEN to PROVED or REFUTED, or back to OPEN because a verify query (a worker's check of the proof) found a gap, and in that last case the PROVED line also gets a RETRACT. The other permitted occasion is coming back to an earlier goal.